Beta status for the computer use tool, Claude's desktop control feature on the Messages API, applies to five models: Claude Opus 4.7, Opus 4.6, Opus 4.5, Sonnet 4.6 and Haiku 4.5. All five are in beta on the Claude API, Google Cloud (Anthropic managed and Google managed), Microsoft Foundry (hosted on Anthropic), Amazon Bedrock (bedrock-runtime) and Claude Platform on AWS. Amazon Bedrock, a separate offering from bedrock-runtime, lists only Claude Opus 4.7 and Claude Haiku 4.5 in beta. Haiku 4.5 requires the `computer-use-2025-01-24` header, and the other four require `computer-use-2025-11-24`.